**Does the secret go into headers, the body, or both?**

For an environment variable credential in a Managed Agents vault (Claude API, beta), the secret replaces a placeholder in the agent's outbound requests, and two places are possible: request header values and the request body. The returned credential answers for each place separately, with a boolean named `header` and another named `body`. A response with `header` true and `body` false means that substitution occurs in header values but not in the body. Both booleans belong to the `injection_location` object under `auth`, typed `BetaManagedAgentsInjectionLocationResponse`.